A warehouse inventory app has an agent that runs a long stock reconciliation. Halfway through, a manager types, "The Denver counts were redone this morning." The developer's workaround holds such notes in a local queue and releases them only when the session goes idle, so the correction arrives late.

In Claude Managed Agents (beta, header `managed-agents-2026-04-01`), a session with async tools doesn't need that queue for open calls. The client can send a `user.message` event, the event that carries a user's text, while the agent's tool calls are still open, without waiting for idle. The API also accepts a `user.message` at `requires_action`. There are still a few cases in which the API rejects a message, so the warehouse client shouldn't assume that every send goes through.